Dev likes the colors and layout that his Claude API script produces for a project-management landing page, but the lettering looks bland. He wants better fonts and nothing else disturbed. The Claude Cookbook guide "Prompting for frontend aesthetics" (October 21, 2025) recommends isolating a single design dimension to improve one aspect without changing others. Its example appends typography guidance, wrapped in `<use_interesting_fonts>` tags, to the base system prompt. The helper below is a shortened form of the guide's Python SDK function:

```python
import os
from anthropic import Anthropic

client = Anthropic(api_key=os.environ.get("ANTHROPIC_API_KEY"))

def generate_html_with_claude(system_prompt, user_prompt):
    full_response = ""
    with client.messages.stream(
        model="claude-sonnet-5-5",
        max_tokens=64000,
        system=system_prompt,
        messages=[{"role": "user", "content": user_prompt}],
    ) as stream:
        for text in stream.text_stream:
            full_response += text
    # the full helper then extracts the HTML, saves it and opens it

BASE_SYSTEM_PROMPT = """
You are an expert frontend engineer skilled at crafting beautiful, performant frontend applications.
"""  # opening line only

TYPOGRAPHY_PROMPT = """
<use_interesting_fonts>
Typography instantly signals quality. Avoid using boring, generic fonts.
**Never use:** Inter, Roboto, Open Sans, Lato, default system fonts
</use_interesting_fonts>
"""  # opening lines only

USER_PROMPT = "Create a SaaS landing page for a project management tool"

generate_html_with_claude(BASE_SYSTEM_PROMPT + "\n\n" + TYPOGRAPHY_PROMPT, USER_PROMPT)
```

The complete typography prompt goes on to suggest fonts, pairings, weights and sizes.